The Technical Requirements in the cookbook-audit skill's checklist, part of the anthropics/claude-cookbooks repository, say that a notebook should use non-dated model aliases and never dated IDs like `claude-sonnet-4-5-20250929`. The notebook should also be executable without modification except for API keys, use non-deprecated API patterns, and include dependency specifications. For classification, it should be assigned to a primary category and have relevant tags.